A support lead at a scheduling company keeps getting tickets from customers whose Zoom connection drops now and then. The on-call developer finds that the service saves each new access token but keeps the renewal credential it received on the day the customer first connected.

The OAuth 5-Minute Preflight Runbook in the partner-built Zoom plugin for Claude describes this pattern in its refresh rotation reminder. It says to treat Zoom refresh tokens as rotating credentials and to persist the new refresh token returned by the refresh response. Its stated reason is that using stale refresh tokens causes intermittent auth failures later.

The developer changes the refresh routine so that, after every refresh, it stores the latest refresh token from the response in place of the old one. For a refresh that fails anyway, the runbook calls for a re-authorization fallback.